**Our Claude Code mod needs to read an image that a user attaches to a prompt and to know how the session is signed in. Are there APIs for this?**

There are two, both added in Claude Code 2.1.299 (October 14, 2026), and both are for mods installed by managed settings. A mod extends Claude Code through hooks such as `prompt.submit` and through `$` APIs.

`$.prompt.media` lets the mod's `prompt.submit` hook read the bytes of an image or document attached to the prompt.

`$.session.identity()` reports how the session is signed in. It also gives the session's organization and email, on one condition: the managed `forceLoginOrgUUID` setting has to list that organization.